**Plugin hooks in Claude Desktop for Claude for Government**

Hooks are one of the capabilities a plugin can add to Claude, alongside skills, slash commands, and sub-agents. In Claude Desktop for Claude for Government, a plugin's hooks run on the user's own machine. They run at defined points during a session. A user who installs a plugin that includes hooks therefore has those hooks executing locally on the computer in use.